Ingrid's data team already runs its pipelines on AWS Step Functions. She wants an assistant to launch them, yet she does not trust prompts alone to make it check back on each run.

The Model Context Protocol (MCP) Tasks proposal, SEP-1686, created 2025-10-20, aimed at this situation. Systems such as AWS Step Functions, Workflows for Google Cloud and CI/CD platforms already maintain execution state, logs and results. The proposal let MCP servers expose those existing APIs through thin MCP wrappers, without handing the responsibility for polling to a fallible agent.

Ingrid's server would map its workflow API to tasks, durable state machines that wrap a request, and the requestor would poll by task ID and fetch the result later. SEP-1686 is the historical record of the experimental `2025-11-25` feature; the draft specification moves tasks into the `io.modelcontextprotocol/tasks` extension (SEP-2663).